**Availability of custom tools on Claude**

Custom tools, the tools that a developer defines for Claude to call, are available on every model. The APIs listed for them depend on the platform.

| Platform | APIs listed for custom tools |
| --- | --- |
| Claude API | Messages API, Managed Agents |
| Amazon Bedrock | Messages API, Managed Agents |
| Claude Platform on AWS | Messages API, Managed Agents |
| Claude Models on Google Cloud (Anthropic managed) | Messages API, Managed Agents |
| Amazon Bedrock (bedrock-runtime) | Messages API |
| Claude Models on Google Cloud (Google managed) | Messages API |
| Microsoft Foundry | Messages API |

Each listed API supports all models.